A breaking or fundamental change to the interceptor specification in the Model Context Protocol (MCP) has the longest path: group consensus, then Core Maintainer approval plus wider review. An additive change skips the wider review but still goes to the Core Maintainers after consensus. Scope expansion also needs their approval, whereas in-scope technical design takes consensus alone. These are the authority levels of the MCP Interceptors Working Group.